Kofi, a real estate agent, has his exported notes from another AI assistant on the clipboard and can't tell where in Claude they belong. His Settings show a "Generate memory from chat history" option, which puts him on Claude's legacy memory experience. On legacy memory there are two ways to start a memory import.

The first runs through Settings: go to Settings > Your Claude (Settings > Capabilities in the older Settings layout), find the Memory section, and select "Import." The second starts on the home screen, where he clicks "Get started" on the "Import memory to Claude" card.

Either route opens a screen with a text box for the exported text. Imports work on the web and Claude Desktop, are experimental, and aren't currently available for Enterprise plans on the legacy memory experience.